Top-level `cache_control` on `messages.create()` turns on automatic breakpoint placement for Claude API prompt caching. The breakpoint, which marks where the cached prefix ends, lands on the last cacheable block of the request. This is the simplest option when fine-grained placement isn't needed. The field goes at the request level instead of inside a content block:

```json
{
  "cache_control": {"type": "ephemeral"},
  "messages": [...]
}
```